The `code-standards` skill, part of the fictional `code-quality` plugin that the plugin-structure skill of plugin-dev uses as its standard example (anthropics/claude-plugins-official), includes five security practices. They are to validate all external input, sanitize data before output, use parameterized queries, never log sensitive information, and keep dependencies updated.